`mcpServers` in the TypeScript Claude Agent SDK, and `mcp_servers` in Python, is one place where MCP servers are both configured and authenticated. Claude Managed Agents (beta) divides those two jobs between two resources. The server declarations go on the agent, which you create once and reuse. The credentials for those servers are provided on the session, through a vault.